Ivan is turning failed moves of personal Claude accounts into readable help desk messages. His lookup table throws an error on any code it hasn't seen, and he is unsure which side the codes refer to.

The codes come from the Compliance API. In `GET /v1/compliance/activities`, an `account_migration_failed` record has an optional `failure_reasons` array, with each reason listed once. In these values, "source" means the member's personal account and "target" means the organization:

```json
{ "type": "account_migration_failed", "failure_reasons": ["source_too_large"] }
```

Values may be added over time, so an unrecognized value should be treated as a generic failure. Ivan replaces the error with a default message. He also handles a missing array, loops over every entry, and writes no special text for `"unspecified"`, which is a listed value but is never emitted.